Sizing nodes for a customer-onboarding agent, a SaaS team needs two numbers: how long a quiet session keeps a pod, and how many spare pods sit waiting. The team hosts Claude Managed Agents (beta) sessions with Anthropic's `cma-sandboxes` Helm chart, one pod per session, and is comparing Amazon EKS with Google Kubernetes Engine (GKE).

Each number has a chart setting:

| Setting | Meaning | Default |
|---|---|---|
| `sandbox.idleTimeout` | Idle time before a session's pod stops | 30 minutes |
| `sandbox.warmPoolSize` | Pods kept ready for new sessions | Two |

The second row depends on the cluster. The chart keeps this warm pool everywhere except on GKE. With the defaults, an EKS estimate should count two standby pods on top of the session pods, and a GKE estimate should count none.